**Is `anthropic-version` mandatory when deleting a workspace member?**

Short question: must I set the version header on the Claude API call that removes a workspace member, and with what value?

**Answer:** It is optional. The Claude API's Delete Workspace Member endpoint, one of the beta organization endpoints, lists `anthropic-version` as an optional string header. The documented example does include it, with the value `2026-10-21`:

```bash
curl https://api.anthropic.com/v1/organizations/workspaces/$WORKSPACE_ID/members/$USER_ID \
    -X DELETE \
    -H 'anthropic-version: 2026-10-21' \
    -H "Authorization: Bearer $ANTHROPIC_API_KEY"
```

If you want your request to match that example, send `anthropic-version: 2026-10-21`. In the command, `$WORKSPACE_ID` holds the ID of the workspace and `$USER_ID` holds the ID of the user being removed.